Tracing for a board-game rules assistant tags each incoming request with a value taken from its headers, while the application logs an identifier taken from the JSON body. The developer plans a mapping table so that a trace can be matched to a log line when Anthropic reports a change in a Claude Managed Agents session.

No mapping is needed. On a Managed Agents webhook, which is a signed POST from Anthropic to your HTTPS endpoint, the `webhook-id` header and the body's top-level `id` are the same value, such as `whe_9d5c1f7e...`. Searching traces and logs for that one string finds both sides.

Because the value belongs to the event, neither copy changes when a delivery is retried, and several traces may share it. The headers must still reach the Python SDK's `client.beta.webhooks.unwrap()` untouched, since that call verifies the signature.